**Q: We've attached a pile of skills for Claude in our Slack channels over the past while, and honestly I've lost track of whether Claude ever touches half of them. Is there anywhere I can check?**

Yes. Claude Tag analytics has a Skills view, announced in beta on October 26, 2026, that answers exactly this. For each skill attached in your organization's Slack channels, it shows how often Claude runs that skill. It also shows which attached skills go unused, so the ones Claude never calls on are visible alongside the ones it runs regularly. The view is listed for Team and Enterprise accounts.